To show how production compared with the plan, Anthropic's Claude for Manufacturing plugin reports variances by line, cell and product, flags the rows that are provisional, and lists the normalizations it proposes. A table per asset or line then gives availability, performance and quality their own columns, with the quality-convention line beneath it. These two displays are the output-against-plan and OEE (overall equipment effectiveness) parts of the Today panel that the morning-plant-pulse skill writes.